"Core business processes" is the fourth and top level of the AI maturity curve in Anthropic's guide "The AI Investment Firm". At this level Claude runs the process, and a person reviews the exceptions and approves the results before they are acted on. The guide describes the end state as Claude running a process end to end, with a person checking the exceptions and a sample of the rest.